**From sign-in to printed answer: tracing one Claude API call in Java**

A program written with the Anthropic Java SDK can reach Claude without a single credential in its code. The method `AnthropicOkHttpClient.fromEnv()` looks to the environment for credentials, and it accepts three kinds: the `ANTHROPIC_API_KEY` variable, the `ANTHROPIC_AUTH_TOKEN` variable, or the profile that results from signing in with `ant auth login`. A developer who has run that command can therefore use the program below as it stands.

```java
import com.anthropic.client.AnthropicClient;
import com.anthropic.client.okhttp.AnthropicOkHttpClient;
import com.anthropic.models.messages.MessageCreateParams;
import com.anthropic.models.messages.Message;

AnthropicClient client = AnthropicOkHttpClient.fromEnv();

MessageCreateParams params = MessageCreateParams.builder()
    .model("claude-opus-5-6")
    .maxTokens(16000L)
    .addUserMessage("What is the capital of France?")
    .build();

Message response = client.messages().create(params);
response.content().stream()
    .flatMap(block -> block.text().stream())
    .forEach(textBlock -> System.out.println(textBlock.text()));
```

Two classes from two packages cooperate in the client line. `AnthropicClient`, from `com.anthropic.client`, is the type that the variable is declared with. `AnthropicOkHttpClient`, from `com.anthropic.client.okhttp`, is the class that produces the instance, through either `fromEnv()` or `builder()`. That is why creating a client calls for both imports.

Next comes the request object. `MessageCreateParams` collects the model id (`claude-opus-5-6`, which is Claude Opus 5.6), the `maxTokens` value `16000L`, and the user's question. Handing it to `client.messages().create(params)` sends the request and yields a `Message`.

The `Message` does not hold its output as one string. Its `content()` method gives content blocks, so the last statement streams them, uses `flatMap` over `block.text().stream()` to arrive at the text blocks, and prints what `text()` returns for each one.